**Q: What can act as the "validator" in an Agent Skill that just helps write help-center articles? There's nothing to execute.**

A reference document can fill that role. Bundle something like `STYLE_GUIDE.md` with the Skill, and Claude performs the check by reading the guide and comparing the draft with it. Lay out the loop in order. Claude drafts according to the guide, then reviews a checklist: is the terminology consistent, do the examples use the standard format, and are all required sections there? For each problem it finds, Claude records the issue along with the specific section it occurs in, revises the text, and goes through the checklist again. Finalizing and saving come last, and only once every requirement is met.